**The containers for our retired MCP tunnel host are down. Why bother deleting `data/`, and what about backups?**

Deleting the departing install's credentials keeps a new install from using the same certificate authority (CA) again. For a Claude Enterprise MCP tunnel on Docker Compose, they live in `data/`.

Work on the departing install only. If you moved the CA to an added host that became the new first host, confirm that it is there before deleting. Then remove the directory by its full path, which protects other directories named `data`:

```bash
sudo rm -r /path/to/mcp-tunnel/data
```

Backups follow a separate condition: delete any backup of these credentials once no install uses the CA.